**Q: I've been claiming the monthly API credits that come with my Claude Max plan, and I still have some left. If my plan gets refunded, do they vanish, or do I get cash for them?**

Neither happens. Monthly API credits that you've already received remain usable until their expiration, even after the Claude plan is refunded, but those credits can't be refunded themselves. What changes is the future supply: once the plan is refunded, no new monthly API credits arrive. The same rule covers anyone who has claimed monthly API credits on a Claude Max, Ultra, or Team plan, so use the remaining balance before it expires.